Before recommending a tool to his team, Rafael, a backend lead at an online furniture shop, checks it against their stack. The shop needs a relational database, a cache, somewhere to keep product photos, its own web address and servers in more than one region.

The Railway plugin for Claude Code, which deploys and manages apps and infrastructure on Railway, supports four databases: Postgres, Redis, MySQL and MongoDB. It also supports S3-compatible storage buckets, custom domains, private networking and multi-region deployments. Rafael can match his needs to that list: Postgres or MySQL for relational data, Redis for the cache, a bucket for photos, a custom domain for the address and a multi-region deployment for the servers. A request such as "Add a Redis cache to my project" is how he would ask Claude for one of them.